**How can a TypeScript script see where a Managed Agents session stands and what it has used? And does listing sessions need a filter?**

Retrieve the session by its ID and read two fields from the result: `status` and `usage`. The method is `client.beta.sessions.retrieve`, and Claude Managed Agents session IDs look like `sesn_011CZxAbc123Def456`. As for listing, no filter is needed, since `client.beta.sessions.list()` works with no arguments at all.

```typescript
import Anthropic from "@anthropic-ai/sdk";

const client = new Anthropic();

const session = await client.beta.sessions.retrieve("sesn_011CZxAbc123Def456");
console.log(session.status, session.usage);

const sessions = await client.beta.sessions.list();
```

Use `retrieve` when you hold the ID of one particular session, and `list` when you want to see your sessions. Both methods are in the beta namespace of the `@anthropic-ai/sdk` package.